**Why a plugin from a colleague isn't active yet in Claude**

A plugin that a teammate has just given you may sit in your Claude plugins list turned off until you turn it on yourself. On a Team plan that is true of every share, whatever it contains. On an Enterprise plan it is true when the plugin holds more than one skill or includes commands, agents, hooks, or connectors, and also when it reached you only through a user group. These are the rules that Claude applies to plugins delivered with **Share**.